# Case study: the missing 429 retries in the Anthropic C# SDK

**Background.** The libraries in the Anthropic C# SDK are multi-targeted, which means one codebase is compiled for several target frameworks: modern .NET plus `netstandard2.0`. Building them calls for a .NET SDK at least as new as the newest target. Some APIs are missing on netstandard2.0, and `HttpStatusCode.TooManyRequests` is one of them.

**What happened.** According to the repository's CLAUDE.md, a compile guard was once placed around that missing member. The effect was silent: retries on HTTP 429 responses were disabled for every netstandard2.0 consumer.

**What would have kept the retries.** A cast of the numeric status code needs no guard:

```csharp
(HttpStatusCode)429
```

**The rule it illustrates.** Behaviour should be the same on every target. Faced with an API that netstandard2.0 lacks, a contributor uses an equivalent that exists everywhere, as the cast does, or adds an internal shim, a small piece of code that supplies the missing API. Shims live in `src/Anthropic/Shims.cs`, `src/Anthropic/Core/HttpContentExtensions.cs` and `src/Anthropic.Bedrock/LocalShims.cs`. Compiling the behaviour out on one target is the thing to avoid.

**When a split is needed.** The repository's convention for code that differs by target framework is `#if NET` / `#if !NET`, wrapped around just the fragment that differs. CLAUDE.md warns that the `*_OR_GREATER` symbols are easy to misjudge and advises checking which targets define a symbol before relying on it.

**Where each branch is tested.** Tests run on .NET and on `net472`. The `net472` run, which takes place on Windows in CI, is the one that exercises the `netstandard2.0` build, so both sides of a `#if` get tested somewhere.